Binder Gauntlet's interface-confidence screen, tested on public sequences against PD-L1 in Anthropic's life-sciences repository, missed three known binders. On the mean ipSAE of fast ESMFold2, full ESMFold2 and Protenix, the single-domain antibody KN035 scored 0.10, atezolizumab's Fv (variable region, built in two orientations) scored 0.05 and 0.07, and durvalumab's Fv scored 0.08 and 0.01, all in the range of non-binders. Atezolizumab and durvalumab are marketed anti-PD-L1 antibodies, and KN035 is the binding domain of a third, envafolimab, which is approved in China.